Status, severity, roles, fields, updates, channel messages and the AI investigation are the parts of an incident in incident.io that one skill is listed as handling, for both reading and changing incidents. That skill ships in the incident.io plugin for Claude, found in the marketplace on claude.com, under the name `incidents`.